**Worked example: checking the Claude Security plugin's CWE attribution**

A developer is reading the Claude Security plugin for Claude Code in the GitHub repository anthropics/claude-plugins-official and wants to know what third-party material it holds and on what terms. The file to open is `plugins/claude-security/NOTICE.md`, headed "Third-party notices", which covers the Common Weakness Enumeration (CWE) catalog from The MITRE Corporation.

The first step is to identify what was taken. The notices say the plugin maps CWE identifiers to entries of a view called "Weaknesses for Simplified Mapping of Published Vulnerabilities", whose own identifier is CWE-1003. The titles of those entries are carried in the plugin as well.

Next, the developer asks who may use such data and for what. According to the CWE Terms of Use as the notices reproduce them, any organization or individual may use CWE free for research, development and/or commercial purposes. MITRE describes what it grants as "a non-exclusive, royalty-free license".

The third step is to look for conditions. The quoted terms authorize a copy made for those purposes only if the copy reproduces both MITRE's copyright designation and the license.

Finally, the developer confirms that the notices hold both pieces. The license passage is quoted in the file, and this line follows it:

```
Copyright © 2006–2026, The MITRE Corporation. CWE is a trademark of The MITRE Corporation.
```

The first sentence of that line is MITRE's copyright designation, and the second identifies MITRE as the holder of the CWE trademark.